A task, a slow call, a "running" answer, a pause and then the outcome: that sequence is what `messages` holds in a Messages API request with `"model": "claude-opus-5-6"` and `"max_tokens": 16000` once a deferred test run ends. It's the async tools pattern with a `wait` call, and the request's `tools` lists `run_tests` and the wait tool.

```json
"messages": [
  { "role": "user", "content": "Run the tests of the api package and tell me what failed." },
  { "role": "assistant", "content": [
    { "type": "tool_use", "id": "toolu_01", "name": "run_tests", "input": { "package": "api" } }
  ] },
  { "role": "user", "content": [
    { "type": "tool_result", "tool_use_id": "toolu_01", "content": "Started job 12. The tests are still running.", "status": "running" }
  ] },
  { "role": "assistant", "content": [
    { "type": "text", "text": "The tests are running." },
    { "type": "tool_use", "id": "toolu_02", "name": "wait", "input": {} }
  ] },
  { "role": "user", "content": [
    { "type": "tool_result", "tool_use_id": "toolu_02", "content": "A result arrived." },
    { "type": "tool_result", "tool_use_id": "toolu_01", "content": "227 passed, 1 failed: test_login" }
  ] }
]
```